**Q: I typed `/feedback` in Claude Code and got "/feedback is disabled by your organization's policy." What does that actually mean?**

Product feedback is turned off, so the command doesn't open the feedback dialog. Claude Code shows this message for two different reasons.

The first is an organization policy that doesn't allow product feedback from Claude Code. In that case `/feedback`, `/bug`, and `/share` all answer with the message.

The second is an earlier refusal, where the feedback service rejected a report you sent. `/feedback` and `/bug` can then answer with the same message for seven days from that refusal on that machine, on every plan, including Pro and Max. Builds before v2.1.319 didn't show the message for this cause.

The wording alone therefore doesn't prove that a policy is responsible.